**Q: Does Anthropic's Bio-Research plugin have anything for getting flow cytometry or solution analysis data into Allotrope format?**

Its instrument-data-to-allotrope skill, in the knowledge-work-plugins repository, lists native parsers from the allotropy library for both. Flow cytometry has two entries: BD Biosciences FACSDiva, with the `Vendor` enum value `BD_BIOSCIENCES_FACSDIVA` and .xml files, and FlowJo, with the value `FLOWJO` and .wsp files. Solution analysis also has two: Roche Cedex BioHT, which is `ROCHE_CEDEX_BIOHT` with .xlsx files, and Beckman Coulter Biomek, which is `BECKMAN_COULTER_BIOMEK` with .csv files. The `Vendor` enum value is the name that identifies an instrument when you convert a file with allotropy.